**Q: Can I pull users' chats or uploaded files out of Claude for Government with the Compliance API?**

No. The Claude for Government Compliance API returns governance and audit events only. Conversation content, files, and anything your users type into Claude are not part of its responses. What you get is a record of administrative activity: a `user.signed_in` event, for instance, tells you who signed in and when, and `user.role_changed` or `api_key.created` records a change made to a role or a credential. Use it to track sign-ins, roles, keys, and seat assignments in your SIEM, and don't plan on it as a way to read prompts or replies.